A developer for a wine club is deciding whether her first release should remember things, and she wonders how many settings that involves. The twelfth interview question in `/scaffold-commerce-agent` (commerce-builder Claude Code plugin, GitHub repository anthropics/commerce-agents) asks whether memory is in v1. Her answer sets `enable_memory`, and the default is on, so skipping the question leaves memory enabled.

Two related settings are left alone: `memory_retention_days` and `memory_blocked_patterns` keep their defaults unless the user names values. To change either one, she states the values in her interview reply. Both belong to `BaseAgentConfig`, which is found in this file of the repository:

```
commerce-common/commerce_common/config.py
```

If she skips the question, the default is listed as an assumption when the command plays the plan back before writing code.